If you explained some background in an earlier conversation, you may not need to explain it again to the Claude Duet research preview. It can look back through what you discussed before and use that context, provided the conversation was a Claude Duet chat or a chat in Claude held outside of a project. Once you delete a chat, it drops out of what can be found. This ability is Claude Duet's search of past chats.